**Q: If I quit a Claude Code session running in a worktree, how does it decide whether there's anything worth saving? I keep a `.env` in there.**

When you exit an interactive Claude Code session in a worktree that Claude created with git, Claude looks for three kinds of work: changed or untracked files, uncommitted work inside checked-out submodules, and new commits. A git worktree is a separate working directory with its own files and branch that shares your repository's history.

Your `.env` is at risk if it is gitignored. Gitignored files don't count as work in this check, so a worktree holding only those files can look clean and be removed, and the files go with it. Copy out anything you need before you exit.